**Q: As I read it, the Anthropic Python SDK uses `assert_never` only for the type checker and never runs it, so users don't crash on new variants. Have I got that right?**

Yes. For exhaustive dispatch, a chain of branches meant to cover every variant, the CLAUDE.md guide in `anthropics/anthropic-sdk-python` says to end the chain like this:

```python
if TYPE_CHECKING:
    assert_never(x)
```

A new variant then becomes a type error for the SDK's maintainers, and the statement does nothing at runtime. Contributors must not call `assert_never` outside `TYPE_CHECKING`, because a value that this SDK version doesn't know yet would then raise in the user's code. For checks against several types at once, the guide says to use a tuple with `isinstance`.